**I've got a personal skill that works great in Claude Code on my laptop, and I'd love to have it in Cowork too. It's the same skill, so I can just switch it on for my account as is, right?**

That depends on its frontmatter, the settings block at the top of `SKILL.md`. Enabling a personal Claude Code skill for your claude.ai account, for example to use it in Cowork, cloud sessions or scheduled tasks, means uploading it to claude.ai. The upload follows the claude.ai rules, which allow only the six Agent Skills spec fields: `name`, `description`, `license`, `compatibility`, `metadata` and `allowed-tools`.

If your skill sticks to those, it avoids the unexpected-key error. If it carries a Claude Code extension such as `disable-model-invocation` or `argument-hint`, the upload fails until you take that field out.